`## Plant context` is the memory block that the `onboarding` skill of the Claude for Manufacturing plugin writes during setup. It is the authoritative configuration for the plant. Every skill in the plugin reads it by matching on its heading, and its schema is defined in `reference/config-profile.md`. The block is written only after the user has seen the full draft and given an explicit yes in a later turn.